**Q: I've written a few skills myself. How does Brand Voice split content between frontmatter, the main skill file and everything else?**

It follows progressive disclosure, which Tribe AI lists among the key design decisions of its Brand Voice plugin for Claude Cowork. The term describes three layers: frontmatter is lean, `SKILL.md` is focused, and detail lives in the `references/` folder. All three of the plugin's skills have a `SKILL.md` alongside a `references/` folder. The `discover-brand` skill shows the pattern: its `SKILL.md` handles discovery orchestration, while the platform-specific query patterns sit in `references/search-strategies.md` and the ranking algorithm sits in `references/source-ranking.md`.